A newsroom's developer disconnected an Amazon S3 bucket from the paper's internal research assistant, which runs on Claude. Months later a colleague opens the bucket, hoping to connect it again, and finds it still holds files. Both had expected the disconnect to clear it.

The bucket served as customer-owned storage for Enterprise Frontier Safeguards (EFS, in beta) on Claude Platform, and what the developer deleted was its storage destination. That is Anthropic's record of the bucket, and deleting it takes nothing out of the bucket. Transcripts, Safety Cases and the team's responses may all remain. Anyone who has access to both the bucket and its key can read them.

Emptying is therefore a separate job that falls to the newsroom. Before anyone uses the bucket for customer-owned storage again, it has to be emptied, and earlier file versions are part of what must go.